The unprefixed ID `claude-mythos-5-1` names Claude Mythos 5.1 on four platforms:

- Claude API
- Microsoft Foundry
- Claude Models on Google Cloud (Google managed)
- Claude Models on Google Cloud (Anthropic managed)

Amazon Bedrock is the exception, since its IDs for this model carry a prefix such as `anthropic.`. Claude Mythos 5.1 is available only to organizations verified through Anthropic's verification programs.